An open-source maintainer wants the quickest way to let her agent read repositories with her GitHub personal access token (PAT). She would rather not set up a sign-in flow for a first trial.

In Claude Managed Agents, tokens are stored as credentials under a vault, a per-user credential container. For the GitHub Copilot MCP (Model Context Protocol) server, the simplest form is a static bearer token, which is just her PAT. With the Python SDK and `GITHUB_TOKEN` set in her environment:

```python
import os
from anthropic import Anthropic

client = Anthropic()
GH_TOKEN = os.environ.get("GITHUB_TOKEN")

vault = client.beta.vaults.create(
    display_name="Maintainer",
    metadata={"internal_user_id": "u_demo_001"},
)
credential = client.beta.vaults.credentials.create(
    vault_id=vault.id,
    display_name="GitHub Copilot",
    auth={
        "type": "static_bearer",
        "mcp_server_url": "https://api.githubcopilot.com/mcp/",
        "token": GH_TOKEN,
    },
)
```

The `type` is `static_bearer`, `mcp_server_url` names the server the token is for, and `token` carries the PAT. She then passes `vault_ids=[vault.id]` when creating a session.